**Q: Linux user here. What exactly do I type to launch a full-screen Claude Security scan?**

Open a terminal in the repository and run `claude-security --tui --provider <provider>`, choosing `anthropic`, `bedrock`, `vertex` or `foundry` as the provider. On Ubuntu 24.04 and newer, add `--sudo`:

```
claude-security --tui --provider anthropic --sudo
```

The command then asks you to accept the time and the token cost. Type `y` to accept or `n` to cancel.

If you only want the current branch's changes scanned, add `--changes`:

```
claude-security --tui --provider bedrock --changes
```

This starts the scan with the Claude Security plugin for Claude Code and shows its progress full screen.